**Issue #17 in riv2025-long-horizon-coding-agent-demo**

Issue #17 in Anthropic's archived riv2025-long-horizon-coding-agent-demo project exposed a testing gap. According to the project's CLAUDE.md, the agent built the backend correctly, in the order shared, infra, backend, frontend, yet all 220 of its tests were frontend-only. It wrote zero shared, infrastructure or backend tests. The file names the root cause as a hardcoded screenshot gate in `src/security.py`, which prevented marking any test as passing without a Playwright screenshot and a console file. With no verification path for backend tests, CLAUDE.md says, "the agent rationally wrote only frontend tests."